To keep the execution context clean and focused, an approved plan for changing a workbook is passed to a fresh Claude agent. The plan comes from an earlier step, called planning mode, in which Claude reviews the workbook, identifies issues, and asks clarifying questions before any changes are executed. Fundamental Research Labs built this two-step flow into its spreadsheet tool, Shortcut.